**HTTP authentication (MCP Registry)**

HTTP authentication is one of two domain-based ways to authenticate before publishing to the official MCP Registry, which is in preview. It depends on a file that your domain hosts at `/.well-known/mcp-registry-auth`, for instance `https://example.com/.well-known/mcp-registry-auth`. The other domain-based method, DNS authentication, depends on a DNS TXT record instead. With either one, the server's name in `server.json` must have the form `com.example.*/*`, where `com.example` is the reverse-DNS form of your domain name.